Spiral similarity, as `solver_heuristics.md` in Anthropic's math-olympiad plugin defines it, is a rotation plus a scaling about a fixed point. Two directly similar triangles are related by one, and its center often lies on a circle already in the figure. The same file describes angle chasing: cyclic quadrilaterals give equal angles, the tangent-chord angle equals the inscribed angle, and four points are concyclic if and only if opposite angles sum to π.